A school's systems administrator dragged a teacher's old Claude data on top of the folder already on the new laptop and agreed to replace files of the same name. The chats the teacher had started on the new laptop stopped appearing in the app. That is the result of copying over an existing application-data directory, where Claude Desktop on third-party (3P) keeps a user's data.

The copy has a set order. The administrator quits Claude Desktop on both devices without signing out; closing the window isn't enough. Then, if the new device has an application-data directory, the administrator deletes it before copying. Deleting it removes anything the user created in it, so a teacher who already works on the new laptop is better served by an export and import, which adds to existing data.